**Every request fails, prefilled or not**

When all Messages API calls to an older Claude model fail, regardless of what they contain, retirement is one possible cause. That is the state of Claude Sonnet 4.5 on platforms that Anthropic operates, where Claude Opus 4.5 is listed as deprecated. Partners that operate other platforms follow retirement schedules of their own. Moving to the recommended successor of either model takes extra work if the code relies on a prefill, meaning developer-written `assistant` text at the end of `messages`, because those successors reject it.